**How to choose a classic OAuth scope for Zoom Phone voicemail**

These steps follow the scope listings in `classic-scopes.md`, a reference file in the OAuth skill of the Zoom plugin for Claude (`partner-built/zoom-plugin` in Anthropic's knowledge-work-plugins repository).

1. **Decide whose voicemail the app touches.** In Zoom's classic voicemail scopes, as in those for Phone SMS and Recording, plain `:read` and `:write` apply to your own data. Adding `:admin` widens either one to all users, and `:master` views and manages subaccounts' data. The read forms view data, and the write forms view and manage it.

2. **To retrieve your own voicemail, look at `phone_voicemail:read`.** Four APIs are associated with it: Get voicemail details, Get user voicemail details from a call log, Get user's voicemails, and Download a phone voicemail.

3. **To retrieve voicemail for all users, look at `phone_voicemail:read:admin`.** It lists the same four APIs and adds a fifth, Get account voicemails.

4. **To delete a message or change its read status, look at a write scope.** Both `phone_voicemail:write` (your voicemail information) and `phone_voicemail:write:admin` (all users' voicemail information) list exactly two APIs, Delete a voicemail and Update Voicemail Read Status.

5. **For subaccounts, look at `phone_voicemail:master`.** Described as viewing and managing subaccounts' call voicemails, it lists six APIs: Download a phone voicemail, Delete a voicemail, Get user voicemail details from a call log, Get voicemail details, Get account voicemails, and Get user's voicemails.

6. **Check the exact API name against the chosen scope.** Delete a voicemail appears under both write scopes and under `phone_voicemail:master`. Update Voicemail Read Status appears under the two write scopes and is absent from the `phone_voicemail:master` list.